Priya is building an internal tool on the Claude Agent SDK and wants an agent that keeps a to-do board, but she has never seen data, display and agent commands wired together in one project. She would rather read working code than guess.

The email agent demo in the anthropics/claude-agent-sdk-demos repository ships a complete Task Board built on its UI State and Components System, which keeps stored data apart from the React code that draws it. Priya can read four TypeScript files:

- `agent/custom_scripts/ui-states/task-board.ts` defines the state.
- `client/components/custom/TaskBoard.tsx` is the React component.
- `create-task.ts` is the action that creates new tasks.
- `update-task-status.ts` is the action that moves tasks between columns.

Both actions sit in `agent/custom_scripts/actions/`. Together the files cover each layer she needs to imitate.